**Last night's sync crashed halfway. What timestamp does the next poll use?**

*Polling Claude Enterprise remote sessions through the Compliance API with `order_by=updated_at`.*

Go back to the last run that completed and set `updated_at.gte` about 2 hours before that run started. A run counts as complete once it reached a `null` `next_page` and you fetched its transcripts, so the crashed one doesn't qualify. Your initial listing in the default order counts as a run. If the last completed run began at 10:00 UTC, start from roughly 08:00 UTC.

Avoid resuming from the newest `updated_at` you received. That value can trail the activity, by 1 hour or more in a long turn, and one session's time can be stored after another session's later time.